# Worked example: one user tightens Web Fetch in Claude Desktop on 3P

Priya uses Claude Desktop 20.10192.0 on third-party (3P) and wants to approve each page that Claude opens with the built-in Web Fetch tool. Her administrator hasn't restricted the tool.

**Setting it.** She opens the message box's **+** menu, selects **Plugins**, then **Connectors**, and changes **Web fetch** from **Default** to **Always ask**. Claude now asks before each fetch in the Claude and Code tabs, Auto mode included. The third value, **Blocked**, would stop Claude from using the tool. A user can only tighten what the configuration allows.

**When it applies.** Her open Code session picks up the stricter value at once. Her open chat in the Claude tab picks it up with her next message.

**The scheduled run.** A scheduled task in her Claude tab later runs on its schedule in **Auto** and tries to fetch a page. Because Priya set **Always ask** herself, and the configuration didn't, Claude Desktop declines the call. The run carries on without that step.

**Going back.** She returns the setting to **Default** while a command is running in the background of her Code session. The looser value waits while that work runs. On a version before 20.10192.0, it would wait until the session next started.

**If the administrator steps in.** With `WebFetch` set to `"ask"` in `builtinToolPolicy`, Priya sees **Restricted by your admin** and chooses between **Always ask** and **Blocked**. With `WebFetch` in `disabledBuiltinTools`, the row disappears, unless Web Fetch is routed through the organization's own MCP server. If the tool is removed from Code only, the row remains on the **Plugins** page and drops out of the **+** menu in Code.